The dbt plugin for Claude, which can query metrics from the dbt semantic layer, includes seven metric and dimension tools. Its Claude marketplace listing at claude.com/marketplace/plugins/dbt gives their names as follows:

```
list_metrics
query_metrics
get_metrics_compiled_sql
list_saved_queries
get_dimensions
get_dimension_values
get_entities
```

Three of these names refer to metrics, two to dimensions, one to saved queries and one to entities.